The International Rescue Committee's Burkina Faso pilot with Claude tested whether the IRC could make a custom visualization template that could be applied and modified at facility level by a measurement specialist with no coding or engineering experience. Kristy Crabtree, the IRC's global lead of technology for programs, told Anthropic that the IRC asked Burkina Faso to come up with indicators it commonly tracks. The template, worked on with that team, became an HTML dashboard.